**Worked example: checking a matter's budget with Foundation Scoping in Litera for Claude**

A lawyer working in Claude wants to know how spending on a matter compares with its budget. Litera's marketplace listing says its connector exists so that lawyers can answer client, matter, and financial questions, and negotiate from an exact redline, without switching tools. A budget question falls to Foundation Scoping, the connector's budget capability, and the firm needs the matching Litera Foundation product for it.

The lawyer can proceed through the tasks that Foundation Scoping supports:

1. Look up the client and the matter.
2. Find the budget.
3. Review the budget's summary, then its details and categories.
4. Check spend against budget.
5. Look up scoping codes if they are needed.

Ten tools in the connector carry the Foundation Scoping prefix. Seven have `budget` in their names:

```
foundation_scoping__budget_search
foundation_scoping__budget_get_summary
foundation_scoping__budget_get_details
foundation_scoping__budget_get_categories
foundation_scoping__budget_get_progress
foundation_scoping__budget_get_total_realised_value
foundation_scoping__budget_get_warnings
```

The remaining three are:

```
foundation_scoping__client_search
foundation_scoping__matter_search
foundation_scoping__get_nomenclatures
```

Two governance rules shape what the lawyer gets back. Results cover only what the signed-in user is authorized to see, so a budget outside the lawyer's authorization will not be among them. The firm's tenant administrator also chooses who may use the connector and which capabilities are turned on, which means Foundation Scoping has to be one of the enabled capabilities before this sequence can begin.